A paralegal at a regional theater company collects proposed contract edits from several people, and every set arrives in a different layout. She would like one consistent shape for each suggested change.

The `/review-contract` skill in the Legal plugin of Anthropic's knowledge-work-plugins repository sets a six-field format for each redline, meaning each proposed change to contract text:

```
**Clause**: [Section reference and clause name]
**Current language**: "[exact quote from the contract]"
**Proposed redline**: "[specific alternative language with additions in bold and deletions struck through conceptually]"
**Rationale**: [1-2 sentences explaining why, suitable for external sharing]
**Priority**: [Must-have / Should-have / Nice-to-have]
**Fallback**: [Alternative position if primary redline is rejected]
```

Clause and Current language locate the provision and quote it exactly. Rationale runs one or two sentences that can go to the other side. Priority has three levels, and Fallback records the alternative position if the primary redline is rejected. The output is not legal advice and needs review by qualified legal professionals.